**Single-key JSON settings in Claude Desktop on 3P**

`inferenceModels`, `inferenceGatewayOidc`, `managedMcpServers`, `allowedEgressHosts`, and `otlpHeaders` are examples of array- or object-typed keys in Claude Desktop on third-party (3P). Each one is a single key, and its value is one complete JSON document. The app never reads separate keys with dotted names, so an entry called `inferenceGatewayOidc.clientId` in a profile or registry policy has no effect.